# Test plan for a Managed Agents webhook receiver

Before registering an endpoint for Claude Managed Agents webhooks (the HTTPS notifications that Anthropic sends when a resource changes state), exercise the logic that runs after signature verification. In the Python SDK, verification is done by `client.beta.webhooks.unwrap()`, which also rejects payloads more than about five minutes old. A stored fixture therefore belongs in tests of the later steps.

A fixture for an idled session:

```json
{"type": "event", "id": "whe_9d5c1f7e...", "created_at": "2026-03-18T14:05:22Z",
 "data": {"type": "session.status_idled", "id": "session_01XYZ...",
          "session_id": "session_01XYZ...", "organization_id": "8a3d2f1e-...",
          "workspace_id": "c7b0e4d9-..."}}
```

**Case 1: replay.** Feed the fixture in twice and expect one side effect. A retry repeats the top-level `id` unchanged, because that `whe_` value names the event and not the individual delivery. It is the key to deduplicate on.

**Case 2: a new event.** Change only the top-level `id` and expect the handler to act again, since a different `id` means a different event.

**Case 3: header agreement.** If any component takes its key from the `webhook-id` header, give that header the same string as the body's top-level `id`, and keep it fixed in the replay. Real deliveries behave this way: the two values are equal, and neither changes from one retry of an event to the next.

**Case 4: no reliance on the deprecated field.** In the fixture, `data.id` and `data.session_id` both hold `session_01XYZ...`, so a handler that reads the wrong one still passes the cases above. Delete `data.id` from a copy of the fixture and run again. The field is deprecated, and a handler that reads `data.session_id`, the field named for the resource, gives the same result without it.